A museum's cataloguing agent should plan descriptions for 150 donated objects in one go, yet the developer does not want 150 helpers running simultaneously.

Anthropic's orchestration mode example for the Claude API, in which a Workflow tool runs subtasks as parallel subagents, separates those two concerns with two caps. In Python:

```python
MAX_CONCURRENT = 10
DOC_TEST_MODE = bool(os.environ.get("DOC_TEST_MODE"))
MAX_TOTAL_SUBTASKS = 2 if DOC_TEST_MODE else 200
```

`MAX_TOTAL_SUBTASKS` bounds how many subtasks the model may queue in one Workflow call: 200 in a normal run, with `DOC_TEST_MODE` unset. `MAX_CONCURRENT` bounds how many subagents run at the same moment. The 150 objects fit in a single call, and no more than 10 subagents work at once. A large backlog gets planned without being launched all together. The PHP port runs sequentially and ignores `MAX_CONCURRENT`.